A site reliability engineer named Hana wants traces from all of her organization's Claude workspaces sent to one collector. She would rather not fill in a long configuration before seeing anything arrive.

Creating a telemetry destination, the Claude API's record of an OpenTelemetry endpoint that receives spans, needs only two body fields in `POST /v1/organizations/telemetry_destinations`:

```json
{
  "endpoint_url": "https://gateway.example.com",
  "workspaces": {"type": "all"}
}
```

`endpoint_url` is the collector's base URL. It must use `https` and a hostname rather than an IP address, and any port must be 443. Hana leaves off `/v1/traces`, because the API appends that path on delivery. Setting `workspaces` to `all` covers every workspace, including the default one, archived ones, and those created later. Fields such as `display_name` and `headers` are optional.